A long working session on a slide deck could run out of context before the job is finished. To avoid that, the Claude add-in for PowerPoint compacts a lengthy conversation into a new one automatically, which lets the user carry one conversation through a whole workflow. In Claude for PowerPoint (Pro, Max, Team, and Enterprise plans), the name of this behavior is auto-compaction.